**Q: How does a background watch in Claude Code actually work? Is it always a polling loop?**

No, there are two mechanisms. For most watches with the Monitor tool, Claude writes a small script, runs it in the background, and receives each line of output as it arrives. Commands run this way follow the same permission rules as Bash.

When a server already pushes events over a WebSocket, Claude can connect to it directly and skip the polling script. You start that kind of watch by giving Claude a `ws://` or `wss://` URL, and each text message on the socket reaches Claude as one event.